Does a mixed team of models block mid-session rule updates? A wedding-planning service wonders this because its lead agent runs on Claude Opus 4.8 while helper subagents on Claude Sonnet 5 compare florists and caterers. The couple has just cut the guest list, and the app wants to record that as system-level context.

In Claude Managed Agents, the update is a `system.message` event, and it lands on the primary thread only. For that reason, just the agent's primary model is checked for support, and subagent models are not considered. Claude Opus 4.8 supports the event, so the Claude Sonnet 5 helpers are no obstacle, although the text is not placed on their threads.

With the roles swapped and Claude Sonnet 5 as the primary model, the event would be rejected with a `model_does_not_support_mid_conversation_system` validation error, whatever the subagents run on.